Before every release, Sofia scrolls through weeks of commits and copies the notable ones into a history file by hand. As release manager for a desktop app, she finds it tedious, though never difficult.

Changelog updates are well suited to a Claude Code cloud session, which runs Claude Code on cloud infrastructure against a GitHub repository. Claude can review commit history independently, extract the meaningful changes, and follow the existing changelog format. Sofia's prompt names the starting tag, the branch, and the categories:

```
Update CHANGELOG.md with all changes since the v2.3.0 release:
  - Review commits on main branch since that tag.
  - Categorize changes into "Added", "Changed", "Fixed", and "Removed" sections.
  - Include the commit hash for each entry.
```

The task is straightforward enough for Claude to complete without questions about which commits to include or how to categorize them. Sofia delegates the entire update and reviews the result when it is complete.